**Writing the settings path and echoing values in a plugin script**

A Claude Code plugin script locates its settings file best with a relative path such as `FILE=".claude/my-plugin.local.md"`. An absolute path that runs through one specific user's home directory is marked as bad. Likewise, `echo "$VALUE"` is the preferred form, and `echo $VALUE` without quotes is not. Both rules come from the anti-patterns list in the plugin-dev plugin-settings reference, where they appear under the headings Hardcoded Paths and Unquoted Variables.

```bash
FILE=".claude/my-plugin.local.md"
echo "$VALUE"
```